**Q: I believe double and triple clicks in Claude's computer toolset always use the left button. Is that so, and what happens when a click has no coordinate?**

That's right. In the Claude Messages API computer toolset, `double_click` double-clicks the left mouse button and `triple_click` triple-clicks it. The choice of button exists among the single-click actions: `left_click`, `right_click` and `middle_click` click the left, right and middle mouse button respectively.

All five actions treat position the same way. Given a `coordinate`, the click happens at that (x, y) pixel location. If `coordinate` is omitted, the click happens at the current cursor position.